An engineer building a property-listing writer opens his workspace in the Claude Console and sees **Not copied to your storage** where he expected his S3 bucket's name. The message appears at **Cases, transcripts** under **Data retention** on the Workspaces page.

He can fix this one himself. The workspace uses Enterprise Frontier Safeguards (EFS), a beta feature on Claude Platform on AWS, and EFS requires a bucket under **Safety Case and Transcript storage**. That setting tells Anthropic where to send Transcripts and Safety Cases for the team to read.

On the workspace's Data retention page (`https://platform.claude.com/data-controls/retention`), he selects the bucket under **Safety Case and Transcript storage** and clicks **Save**. The bucket should be selected even if the Claude Console marks the setting as optional. Once saved, that setting can't be cleared while the workspace is on EFS.